"Now run the linter" is a sentence Dmitri types into Claude Code many times a day, and he also keeps a hand-written log of his sessions. He would like both chores to happen without anyone remembering them.

Hooks automate actions in Claude Code. A hook runs a script, HTTP request, MCP tool call, prompt or subagent when Claude Code reaches a lifecycle event. Those events include tool execution, session boundaries, prompt submission, permission requests and compaction, and the hooks guide has the full list.

Dmitri can tie his lint script to tool execution and his logging to session boundaries. Hooks execute outside the main conversation and load nothing by default, so they are ideal for side effects like these. Their context cost is zero, with one exception: output that a hook returns and that gets added as messages to the conversation does take up context.